**`user.define_outcome`: one at a time, chainable**

The `user.define_outcome` event, part of the Claude Managed Agents beta, starts an outcome: a loop in which a writer agent works and a grader agent checks the result against your rubric. A session runs only one outcome at a time. When that loop terminates, the session becomes conversational again, and sending another `user.define_outcome` begins a new outcome. The results that end a loop are these:

```python
TERMINAL = {"satisfied", "max_iterations_reached", "failed", "interrupted"}
```